**Three recurring Unreal questions about the Zoom Meeting SDK**

Someone using the Zoom Meeting SDK through its Unreal wrapper may need to know whether a method exists in the C++ wrapper, the Blueprint wrapper, or both. A second recurring puzzle is why the wrapper acts differently from what the native platform SDK docs describe. The third concerns checking that a wrapper version is compatible with the Unreal Engine version in use. All three appear as the common question patterns in `references/unreal.md`, part of the Meeting SDK skill in the Zoom plugin for Claude, found in the `anthropics/knowledge-work-plugins` GitHub repository.